**The dedicated service account for Claude Tag**

A dedicated service account is the identity Claude acts as in the service account form of a Claude Tag Google Cloud connection. It can be created in any Google Cloud project, and it receives the roles Claude needs. It must not hold any permission to mint further credentials or create keys. Claude's console accepts only addresses shaped like `<name>@<project>.iam.gserviceaccount.com`, for example `claude@my-project.iam.gserviceaccount.com`. That rule excludes the default Compute Engine and App Engine service accounts.